Gaps of several tool calls between updates remain normal even in a setup tuned for interactivity, where the harness sends mid-turn reminders (a beta turn-scoped system message) and the system prompt also requests an opening line, brief updates and a recap. A product that depends on constant narration should plan for those gaps. Tasks that run for a long time asynchronously, with no one needing frequent status messages, are a good match, and that is the kind of work for which Anthropic recommends Claude Fable 5.2.